Deleting the CloudFormation stack for a customer-held Enterprise Frontier Safeguards (EFS) S3 bucket, which is the step that ends Anthropic's access, does not remove the bucket policy. The policy stays, along with the bucket, its lifecycle rules and the KMS key. For the policy, this comes from the retention settings `DeletionPolicy: RetainExceptOnCreate` and `UpdateReplacePolicy: Retain`, which Anthropic's template places on the resource named `RetentionBucketPolicy`.